Elena manages a product backlog for a Windows events app. Her list includes a gallery of attendees, a stylized filter for speakers and a combined picture built from several feeds. She wants to know which items need which kind of engineering.

The Zoom plugin's decision guide for the Windows Video SDK sorts use cases between two rendering paths. The Canvas API, where the Zoom Video SDK draws to the window, is recommended for a standard video conferencing UI, a video grid or gallery layout, and simple video display. The Raw Data Pipe, where the app receives frames itself, is recommended for custom video effects and filters, AI/ML video processing, a custom recording format, and video compositing.

By that guide, Elena's gallery belongs to Canvas, while the filter and the combined picture call for the Raw Data Pipe.